A team lead tidying up a Claude application on Vertex AI wonders whether two lines in a Python helper are dead weight. She has never seen them fire and is tempted to delete them:

```python
from datetime import datetime

def get_current_datetime(date_format="%Y-%m-%d %H:%M:%S"):
    if not date_format:
        raise ValueError("date_format cannot be empty")
    return datetime.now().strftime(date_format)
```

This helper is a tool function, a Python function that Claude can call when it needs additional data. The check `if not date_format:` ensures that the code doesn't try to format a date with an empty string. Claude rarely makes this mistake, which fits her never having seen the error. The lines are still worth keeping. If an empty string does arrive, Claude sees the exact message "date_format cannot be empty", which helps it understand what went wrong and how to fix it by retrying with corrected parameters.